**How to get more than 128K output tokens from Claude Haiku 5.5**

Claude Haiku 5.5 reads text and images in a 1M token context window and writes text. The amount it can write depends on the API that carries the request.

1. **Estimate the output.** The synchronous Messages API caps Claude Haiku 5.5 at 128K output tokens. Anything within that limit needs no special handling.
2. **Move longer jobs to the Message Batches API.** There the ceiling can rise to 300K output tokens.
3. **Include the beta header.** The 300K limit is a beta feature and requires `output-300k-2026-03-24`.
4. **Check any other model in the pipeline.** The header also raises the batch limit for Claude Opus 5.5, Claude Opus 5, Claude Sonnet 5.5, Claude Sonnet 5, Claude Opus 4.8, Claude Opus 4.7, Claude Opus 4.6, and Claude Sonnet 4.6.
5. **Budget at the batch rate.** Batch API requests to Claude Haiku 5.5 are half price for input and for output.

As an illustration, take a 50,000-token prompt that produces 250,000 output tokens. The prompt is within the tier for up to 100,000 tokens, where base prices per million tokens (MTok) are $0.10 for input and $0.50 for output. At base prices that is $0.005 plus $0.125, and the 50% batch discount brings the $0.13 total to $0.065. Had the prompt exceeded 100,000 tokens, the base prices would have been $0.50 / MTok for input and $2.50 / MTok for output.